Evaluation runs, backfills, and scheduled jobs such as a recurring issue-triage agent share one trait: they run unattended. For Claude agent work of this kind, prompt caching is the largest way to save money at unchanged quality, and the next largest is the Batch API. It gives 50% off all tokens when results can arrive any time within 24 hours.